Once the amendment-history skill in the commercial-legal plugin of Anthropic's claude-for-legal repository has produced its output, it tells Claude to offer three follow-ups. The first is tracing another provision. The second is a full playbook review of the current agreement as amended, which routes to the vendor-agreement-review skill. The third is a stakeholder summary of the key changes, which routes to the stakeholder-summary skill.